Aisha, a technical writer, has typed many similar "rewrite this paragraph" prompts across her projects. She wants to see the candidates in a list and narrow them to today's work. She uses Claude Code in fullscreen rendering, where `Ctrl+R` opens a history search dialog in place of the classic renderer's inline search.

She types to filter, then moves through the matches with `Up` and `Down` while a preview pane shows the start of the highlighted one. `Ctrl+S` cycles the scope through this session, this project, and all projects, so she can restrict the list to the current session or widen it.

Pressing `Enter` or `Tab` places the match in the prompt input, and `Esc` cancels. The classic inline search differs: there `Enter` executes immediately and `Esc` accepts the match.